Local sessions in Anthropic's Compliance API are sessions that run on users' machines, and three kinds of local data are excluded. On-device activity never sent to Anthropic is missing, for example local files that Claude did not read. Local sessions with zero data retention in effect are not included. In organizations with HIPAA readiness enabled, local sessions from products other than Cowork and Claude Code are also left out.